Hard-coding a per-token price into a cost script from memory is a mistake for any Claude model. A recollected number has no standing as the basis for a dollar figure, whether it ends up in application code or in a written estimate of Claude API spend. Rates differ per model and multipliers apply on top of them, so both need to be looked up at the time of the work. The place to look is Anthropic's Pricing page, and noting when it was read lets others verify the figures.